An indie game studio has an agent hunting a rare desync in its multiplayer netcode, the hardest bug on the project. The agent uses Claude Sonnet 5 with default settings, and the lead programmer would gladly spend more tokens for stronger work.

The effort parameter, which trades token spend against intelligence, has two levels above the default of `high` on Claude Sonnet 5. The `xhigh` level (extra high effort) is the recommended setting for the hardest coding and agentic use cases, so it is the one to choose for this hunt. Above it, `max` delivers absolute maximum capability and places no constraints on token spending.

At either level the programmer should leave headroom in `max_tokens` for thinking and tool calls. A tight limit on a long task can produce a truncated answer with `stop_reason: "max_tokens"`.